A budgeting manager at a software company wants two lines in her monthly sheet: Claude spend served from the US region and spend served globally. Her first export showed no region at all.

The region was missing because she hadn't asked for it. In the Claude API's beta Get Cost By Dimension endpoint, `group.inference_geo` is the inference region, `global` or `us`, and it is null unless `inference_geo` is in `group_by[]`.

```bash
curl -G https://api.anthropic.com/v1/organizations/analytics/cost \
    -H 'anthropic-version: 2026-10-21' \
    -H 'anthropic-beta: analytics-usage-cost-2026-08-24' \
    -H "Authorization: Bearer $ANTHROPIC_API_KEY" \
    -d 'starting_at=2026-09-01T00:00:00Z' \
    -d 'group_by[]=inference_geo'
```

Grouped rows can still show null where the region is not set. To look at only that cost, she filters with `inference_geos[]=not_available`, which matches exactly those rows. Her sheet therefore needs a third line for spend with no region.